The Binder Gauntlet design brief is a prompt in Anthropic's binder design guide that takes about an hour of session time on one local GPU. It first asks Claude to choose a binding site and justify it. The next instruction concerns controls:

```
2. Run the reference panel in controls/ through exactly the screen you will use for candidates,
   first, and write the numbers to controls/reference-points.md, so every later number has
   something to be read against.
```

The guide says to paste its prompts unchanged on the first run. On later runs, users change the target lines, constraints and budget but keep the structure.